Error logs won't reveal every problem after self-hosted Claude Managed Agents is upgraded from 0.16.0 or earlier, so three behaviors need a deliberate check. A wrong memory store permission traces back to a numeric `access` value. A connection that ends mid-turn can be an event stream reaching 10 minutes with no event. Standard speed from an existing agent points to unmet fast mode requirements, which concern Claude Opus 4.8 and every model served through a `bedrock-invoke` model gateway, Microsoft Foundry, or Amazon Bedrock.